The developer of a recipe-planning assistant adds a message meant to make Claude think less on simple follow-ups. The Claude API answers with a 400 error: `messages.N.output_config: Extra inputs are not permitted`, where `N` is the index of the added `system` message.

What's missing is a beta header. Beta headers open up experimental features and new model capabilities before those join the standard API. Per-message effort, which changes the effort level mid-conversation through a `system` message, is a beta feature that requires `mid-conversation-output-config-2026-07-01`. In the Python SDK, the value goes in `betas`:

```python
client = anthropic.Anthropic()

response = client.beta.messages.create(
    model="claude-opus-5-6",
    max_tokens=4096,
    output_config={"effort": "high"},
    messages=[
        {"role": "user", "content": "Plan three weeknight dinners."},
        {"role": "assistant", "content": "1. Lentil soup. 2. Stir-fry. 3. Pasta."},
        {"role": "system", "content": [], "output_config": {"effort": "low"}},
        {"role": "user", "content": "List just the dish names."},
    ],
    betas=["mid-conversation-output-config-2026-07-01"],
)
```